INC-2005, a fictional test-fixture incident in Anthropic's On-Call Kit (anthropics/oncall-kit), depicts a silent coverage gap in CI. A change to the skip filter over-matched, so some tests stopped running even though pipelines kept reporting green. In the invented thread, Jordan Lee spots the problem on 2026-05-26 when a test broken on purpose never runs. Priya Shah finds that the executed-test count dropped 9% three days earlier, traces it to the skip-filter change on 05-23, and reverts that change. Once the revert merges, the count recovers.